# Design note: a repository research agent on Managed Agents, written in C#

**Goal.** A team builds an agent on Managed Agents with the Anthropic C# SDK. It reads an open-source GitHub repository, fetches web pages and runs in a multiagent setup. This note sets the minimum SDK version.

**Repository access.** The repository is public. Version 12.47.0 (2026-09-10) added support for mounting public GitHub repositories in Managed Agents sessions without an `authorization_token`, so the design omits that token. That addition names public repositories only.

**Tool permissions.** Auto mode tool permissions for Managed Agents were added in the same 12.47.0 release.

**Web fetch.** The version that matters here is 12.54.0 (2026-10-07), which added `url_sources` to the Managed Agents `web_fetch` tool config. It is easy to confuse with 12.48.0 (2026-09-15), which added `url_sources` to the web fetch tool. The `content_too_large` `web_fetch` error code dates from 12.47.0.

**Stops and failures.** Version 12.52.0 (2026-09-30) gave session idle events a refusal stop reason and `stop_details`. It also added repository error types to session errors. The event handler reads the stop reason on idle events and handles repository errors as their own case.

**Orchestration.** Workflows, multiagent configuration and thread status filtering came to Managed Agents in version 12.55.0 (2026-10-09).

**Identity.** Agents gained `execution_identity` in version 12.56.0 (2026-10-14).

**Decision.** Multiagent configuration sets the floor at 12.55.0. The team pins 12.56.0 so that `execution_identity` is available as well.